`claude-fable-5` and `claude-mythos-5` are Active Claude models whose tentative retirement is not sooner than June 9, 2027. Two other Active models follow within weeks: `claude-sonnet-5` at not sooner than June 30, 2027, and `claude-opus-5` at not sooner than July 24, 2027. Active means fully supported and recommended for use, and none of the four has a deprecation date. These dates cover Anthropic-operated platforms like the Claude API, not partner-operated ones like Amazon Bedrock.